# Design note: sequencing cost reductions for a Claude API agent

**Goal.** Bring an agent's Claude API spend within budget while its eval, a fixed test set with a pass threshold, keeps passing.

**Phase 1: keep the model fixed.** Apply prompt caching, move non-interactive work to the Batch API, manage input and output tokens, and make the agent loop more efficient. These are free wins. Taking them before any model change keeps the product's intelligence ceiling as high as possible.

**Phase 2: check whether the model is current.** When the product runs on a Claude model that is a generation behind, test the newer model with a lower `effort` setting. `effort` is the parameter that scales how many thinking and tool-use tokens the model spends. Moving up while lowering it can turn out to be the cheapest change available, so it is measured before any step down in tier.

**Phase 3: descend gradually.** Reduce `effort` on the baseline model one level at a time, running the eval at each level. A pass at `low` is the signal to move down one model tier, set `effort` back to `high` and begin again. The chosen configuration is the least expensive one that still meets the bar.

**Metric.** Decisions use cost per task and not the per-token rate. The two can disagree: a more capable or more recent model that needs fewer turns may finish the whole job for less.

**Rejected alternative.** Switching straight to the tier with the lowest token price was rejected. It lowers the intelligence ceiling at the outset and skips savings that leave the model untouched.